**Q: Data integrity standard for AI systems in GxP environments?**

Anthropic's Enterprise AI Transformation Guide for Life Sciences points to the ALCOA+ principles. For software that supports regulated development and manufacturing, which must meet Good Practice (GxP) expectations, the guide calls for data integrity that meets ALCOA+ so that records stay attributable, legible, contemporaneous, original and accurate. It lists this as one of the things to build for from the start under GxP and 21 CFR Part 11, next to risk-appropriate validation and audit trails that are tamper-evident, attributable and readily searchable.